A database administrator is reviewing how a colleague's agent will set up a local test database in a container. Her question is narrow: when the agent starts the container, which image will it be taught to use? She wants the engine her team actually targets, not a stand-in.

Microsoft's Azure SQL Developer plugin, in the Claude plugin marketplace, addresses this point directly. The plugin provides agent skills for Azure SQL Developer, which is the Azure SQL Database engine running locally in a container. Microsoft's listing says the skills teach the agent to do its work "using the real Private Preview image instead of the SQL Server image."

For her review, two details follow. The agent is directed to the Azure SQL Developer image rather than the SQL Server one, and the listing describes that image as being in Private Preview.